Last week a structural biologist told Claude that her group had switched to a different protein target. She would like later conversations to reflect news like that, but she has no wish to maintain a running document of everything important she has mentioned.

Claude's memory is the feature that handles this. If memory is turned on, Claude takes notes on important things she shares and includes those notes in its context, the material it reads when replying. Claude is the author of the notes, unlike global instructions, which she would write herself. The note-taking happens only with memory turned on, so she should check that it is.

Memory notes are in every chat, which means they take up room in every chat too. For details that apply to only some conversations, a folder of files that Claude references selectively is the better place.